A Claude for Enterprise administrator whose organization has Zero Data Retention (ZDR) faces a gap: developers could sign in to Claude Code with an account outside that organization, and those sessions would not get ZDR. The administrator can require that every claude.ai login in Claude Code belongs to the ZDR organization by deploying two managed settings, `forceLoginMethod` and `forceLoginOrgUUID`.